**How to Check the Startup of a Zoom Contact Center Web Integration**

These steps follow the Contact Center Web 5-Minute Preflight Runbook, a checklist in the partner-built Zoom plugin in Anthropic's knowledge-work-plugins repository.

**Step 1: Confirm the surface.** Establish the channel target and the integration mode for Web before anything else. The runbook notes that the Contact Center app path and the web embed path have different lifecycle rules. When a mobile SDK is involved, also verify the native service lifecycle and the order in which listeners are registered.

**Step 2: Match the credential to the use case.** Chat, video and ZVA entry points take an `entryId`. Scheduled callback and campaign/tag use cases take an `apiKey`. If the integration needs in-client app behavior, verify the Zoom App credentials and the required scopes as well.

**Step 3: Compare the code against the lifecycle order.** The runbook gives four stages:

1. Initialize the SDK context early.
2. Get the channel service, and register listeners or delegates before taking actions.
3. Authenticate or log in where that is required.
4. Start or fetch the channel UI and handle engagement status transitions.

**Step 4: If the UI does not open, return to steps 2 and 3.** The runbook's decision tree ties this symptom to an invalid `entryId` or `apiKey`, or to a missing init/listener sequence. For a chat entry point that shows nothing, this means checking that the `entryId` is valid and that initialization and listener registration both happen ahead of the call that starts the channel UI.